Download artifact content, an endpoint of the Claude API's Compliance API, can be called with curl to retrieve the full text of an artifact version:

```bash
curl https://api.anthropic.com/v1/compliance/apps/artifacts/$ARTIFACT_VERSION_ID/content \
    -H 'anthropic-version: 2026-10-21' \
    -H "Authorization: Bearer $ANTHROPIC_COMPLIANCE_API_KEY"
```

Here `$ARTIFACT_VERSION_ID` holds the artifact version's tagged ID, for example `claude_artifact_version_abc123`, and `$ANTHROPIC_COMPLIANCE_API_KEY` holds the key sent as a bearer token. The `anthropic-version` header is set to `2026-10-21`.